**Q: If one of our API keys ends up in a public repo, does the Claude Console IP allowlist actually help?**

Yes. The IP allowlist, a beta feature Anthropic announced on November 5, 2026, limits where an organization's API keys work. Once the list is set up, any request to a covered service that arrives from an address outside the list is refused. Someone who finds the leaked key and tries it from their own network would have those requests turned away. Anthropic's claim is that this makes a leaked key "much harder to use," which is a more modest statement than saying the key becomes useless. The refusal applies to covered services and to addresses that are not on the list.